The email-agent demo in the anthropics/claude-agent-sdk-demos repository gained IMAP email searching in version 1.0.0, dated 2025-08-01. IMAP is a protocol for accessing mail on a server, and the release supported searching email over it with various criteria. Email search examples and documentation accompanied the feature in that same version.